`plugin_share` is the `type` of each object in the shares list of the Claude Enterprise Plugins API. It describes one audience with which the owner of a member-owned plugin has shared it, using `plugin_id`, `target` and `granted_at`. The `granted_at` value is when the share was given. If the owner later changes the share in claude.ai, it becomes the time of that change.

```json
{
  "type": "plugin_share",
  "plugin_id": "plugin_01Mr2wP7sU3aJ8vX5cY6nS9t",
  "target": { "type": "organization_member", "user_id": "user_01WCz9BvGLdMYRUMmcAxMWvW" },
  "granted_at": "2026-08-20T15:12:00Z"
}
```